"We never display any reasoning, so thinking can't be the cause," says a developer whose property-listing writer times out on complex requests. The app reaches Claude through the LiteLLM gateway, using an OpenAI-format route that it kept from an earlier integration.

Thinking can still be the cause. While Claude reasons, the Claude API sends events without text, such as empty `thinking_delta` events, to keep the stream open. LiteLLM's OpenAI-format routes, `/chat/completions` among them, discard those empty events. They never reach the client, so a long period of thinking can run past its timeout. Whether the app shows summaries of the reasoning makes no difference.

Any one of three fixes avoids the problem. The developer can lengthen the client's timeout, switch to LiteLLM's `/v1/messages` route, or, on a LiteLLM proxy, set `sse_keepalive_ping_interval_seconds` to `15` under `litellm_settings` in the proxy's configuration file.